"Building with the Claude 5.5 Family: Choosing the Right Model and Getting More from Every Token" is an on-demand webinar from Anthropic. It covers two practical questions for people building on the Claude Platform: how to choose between Claude Opus 5.5 and Claude Sonnet 5.5 for a given task, and how to lower the cost per task. The featured speakers are Lucas Gonzalez, Research Product Manager at Anthropic, and Ben Lehrburger, Member of Technical Staff in Applied AI at Anthropic.